**I'm new to plugins and was curious what actually shows up once I add Unblocked. What are its tools called?**

The Unblocked plugin's page on the Claude marketplace lists two tools:

- `context_research`
- `context_get_urls`

Both names begin with `context_` and are written in lowercase with underscores. Unblocked describes itself as the context layer for agentic software development, which means it supplies coding agents with context from a team's code, conversations, issues, docs, product and production systems. Although Unblocked connects to many services, including GitHub, Slack and Jira, the Tools list on its marketplace page has only these two entries, `context_research` and `context_get_urls`.